To resonate with an audience, a campaign needs a single sentence expressing what people should think, feel or do, plus 3-4 points that elaborate on benefits, answer objections or supply evidence. Every one of those points needs backing from testimonials, case studies, data or third-party validation, and the offering must be set apart from competing options, including the option of taking no action. Core message, supporting messages, proof points and differentiation are the names these four elements carry in campaign-plan, the skill in Anthropic's marketing plugin that writes campaign briefs.